**Q: I want Claude to make me something I can open every Sunday to plan my week around job prep. I'm a student. What should go in it?**

Ask Claude for a Career Action Tracker, a forward-looking planning document built from your resume and target job postings. It can contain:

- a side-by-side gap analysis of your target roles
- skill-building projects with timelines
- semester-by-semester milestones
- a networking strategy
- a learning roadmap
- local resources

Say that you want it dense, scannable and formatted for weekly review. In one example for a Berkeley sophomore, the tracker listed five projects with status tracking, ran from Spring 2025 to graduation in May 2027, and included on-campus resources and Bay Area networking events.